Moving from the Claude API to Claude Models on Google Cloud (Anthropic managed) does not change the listed model coverage for defining a versioned agent, and neither does choosing Claude Platform on AWS or Amazon Bedrock. Each of these platforms shows Beta status for Claude Managed Agents agent configurations, and some parts of the feature work differently on Amazon Bedrock. The model support value given for all four is "All models".